A developer at a small publisher, Marc, has a Claude agent copyediting a long manuscript. The agent has just asked to store the house style rules in a new note at `/memories/rules.md`, and Marc is unsure what his code should do with the request.

The request is a `create` command of the Claude API's memory tool, which lets Claude keep notes outside the conversation while Marc's code does the storing. His code handles it in three steps, in this order:

1. It checks that the path points inside the memory folder, before touching any file.
2. It saves the command's `file_text` in the real file that the path matches.
3. It sends Claude a `tool_result` block, which reports the outcome of a tool request, with a short message such as "File created successfully at: /memories/rules.md".